**Q: How does a listener in the Email Agent Demo alert me, and can I mark some alerts as more important than others?**

It calls `context.notify()`. In Anthropic's Email Agent Demo, each listener's handler receives a `ListenerContext` object, and that object's `notify` method takes a message and an options object containing a `priority`. Three priority values are available: `"high"`, `"normal"` and `"low"`.

```typescript
await context.notify(`Urgent email: ${email.subject}\n${analysis.reason}`, {
  priority: "high"
});
```

This call comes from the listener-creator skill's template, where `email` is the message being handled and `analysis` is the result of an earlier AI classification made with `context.callAgent()`. The skill's best practices also advise notifying only when something is truly important.